A remote Model Context Protocol (MCP) server that requires OAuth needs an access token before Claude can reach its tools through the beta MCP connector on the Messages API. The developer completes the OAuth flow first, refreshes the token as needed, and places it in the definition of that particular server within `mcp_servers`. The field for it is named `authorization_token`, as in this server entry:

```json
{"type": "url", "url": "https://example-server.modelcontextprotocol.io/sse", "name": "authenticated-server", "authorization_token": "YOUR_ACCESS_TOKEN_HERE"}
```